An MBA student interning on a research desk is asked to confirm that a stock's valuation multiple, based on the past year's profits, was computed correctly. She needs the formula and the inputs.

The earnings-preview-beta report template in the S&P Global plugin (anthropics/financial-services) spells both out. LTM P/E, the last-twelve-months price-to-earnings ratio, is the current stock price divided by the sum of four quarterly earnings-per-share figures: Q1 + Q2 + Q3 + Q4. The appendix row shows the arithmetic in this shape:

```
Price $XXX.XX / (Q1 EPS $X.XX + Q2 EPS $X.XX + Q3 EPS $X.XX + Q4 EPS $X.XX) = XX.Xx
```

Every input is a hyperlink to its own appendix reference, such as `<a href="#ref-8" class="data-ref">Q1 EPS $X.XX</a>`, so she can trace each number separately. The row is labeled "S&P Capital IQ (calculated)", which marks it as derived from that data.